**Q: Do I need to create a separate Anthropic service account inside each workspace?**

Service accounts aren't created inside workspaces. A service account (`svac_...`) is a named, non-human identity that lives at the organization level, and every one is a member of your organization's default workspace.

To let it act in any other workspace, add it as a member of that workspace. The requirement applies to both kinds of credential: federated tokens from Workload Identity Federation and service account keys scoped to the organization. For example, if a reporting job should call the Claude API in an "analytics" workspace, add the job's service account to that workspace before it tries to act there.